`scripts/ops` is a helper in the openshell-policy quickstart of Anthropic's claude-quickstarts repository. It runs any command inside the ops container, a container that sits beside the Dockerized NVIDIA OpenShell gateway and has the repository mounted at its own path.

```sh
scripts/ops <command>
```

The OpenShell CLI, the prover (`openshell-prover`, OpenShell's policy solver), `ant` and agentpolicy (the quickstart's own policy code) all run in that container. The container exists because the gateway lives on Docker Desktop's Linux VM network, which nothing on the Mac itself can reach.